Grace has been asked to build an on-call channel in Slack for a new data engineering team. She plans to have Claude Tag watch dashboards and investigate alerts there, but she is facing a blank document where the playbooks and templates should be.

The On-call kit is a related resource for exactly this work. It lives at github.com/anthropics/oncall-kit and provides reference playbooks, templates and guided setup for an on-call channel.

Grace can start from the kit for the channel's setup, then use Claude Tag for the watching itself. That part needs a Monitoring connection in the channel, such as Datadog, Sentry or PagerDuty. With it, she pastes Slack messages mentioning `@Claude` to schedule dashboard checks, investigate single alerts, or run a standing watch that posts only changes.